**When I run Claude Code's `/code-review` without any arguments, it looks at my whole branch compared with the default branch, right?**

Yes, on most models, starting with Claude Code 2.1.329. That release changed `/code-review` with no target to review the entire branch against the default branch, and it fixed a bug in which the diff was lost on branches with multiple commits.

Pull request reviews changed too. Both `/code-review <pr number> --fix` and `/code-review` given a pull request URL now stop without reviewing anything when the `gh pr diff` command is refused or fails.